A security team that needs an executive-ready update can ask Claude to generate one from the team's Mend.io data. The same team can request a summary of critical findings, a view of overdue or blocked remediation work, a comparison of risk between applications or between teams, or the trends in its data. These requests are made possible by Mend AppSec MCP, which is listed in the Claude marketplace.